The Claude Mythos family (Claude Mythos 5.2, Claude Mythos 5.1 and Claude Mythos 5) is listed in full for Messages API classifier refusals on the Claude API, on both the Anthropic managed and Google managed options of Claude Models on Google Cloud, and on Microsoft Foundry (hosted on Anthropic). A classifier refusal is a response with `stop_reason` set to `refusal`, returned after a safety check declines the request. At the other extreme, Claude Platform on AWS and Microsoft Foundry (hosted on Azure) name no Mythos model at all.